`/policy-redraft` is a skill in the regulatory-legal plugin, also titled the Regulatory Counsel plugin, in Anthropic's GitHub repository anthropics/claude-for-legal. It produces a proposed marked-up redraft of a policy that closes a gap found by `/regulatory-legal:gaps` or `/regulatory-legal:policy-diff`. A gap here is a place where an existing policy falls short of a regulation. The skill's output is a first draft for internal review, and it is not meant for direct application to approved policy documents.